**Q: I'm new to administering our Enterprise plan. I found the Cowork network options under Capabilities, but where do I manage connectors and desktop extensions?**

A: They have their own page. On Team and Enterprise plans, the admin manages connectors and desktop extensions in **Organization settings > Connectors**. **Organization settings > Capabilities** holds the network access settings for the shell commands that Claude runs in a Cowork task's virtual machine: **Allow network egress**, **Domain allowlist** and **Additional allowed domains**.

Those network settings don't apply to connectors or desktop extensions, so adding a domain there doesn't change what they can reach. Connectors and other MCP servers that a plugin adds might be an exception in setups where Claude starts them in, or contacts them from, the virtual machine.